Wen is helping a teammate over a call. He asks her to check whether a particular memory file is loaded in her Claude Code session, and she reports that the `/context` output doesn't name individual items. She is about to conclude that her installation is broken.

The difference is her display mode. She runs Claude Code in fullscreen mode, and in that mode `/context`, the command that shows what occupies the context window, collapses its per-item breakdown.

Adding one argument expands it:

```
/context all
```

With the breakdown expanded, she can look through the individual items and tell Wen whether the file is there. The collapsing applies to fullscreen mode, so anyone using that mode who needs item-level detail from `/context` should run `/context all`.